**What each user does to leave Claude for Government Web**

For an individual user, the move from Claude for Government Web takes two required actions and one optional one. The optional action is running the Claude for Government Web import, which copies the user's own conversations and projects. The required actions are getting Claude Desktop, by installing it or receiving it, and then signing in by choosing **Sign in with your organization**.